At a design agency on Claude's Team plan, administrator Jonas has already turned on "File uploads to connectors" in Organization settings > Connectors. Uploads reach one connected app, but another connector still can't receive anything Claude sends.

For file transfers with connectors (beta) on Team and Enterprise plans, the fix for a connector that can't receive files is to remove it and add it again from the connectors directory. File transfers work only with directory apps whose developer has added file support, so custom connectors and MCP servers you add yourself don't qualify.

The job isn't finished once the connector is back. Removing a connector can reset who has access to it, so Jonas should check access afterward. Noting who has access before he removes it gives him something to compare against.